A change that touches both `https://github.com/org/frontend` and `https://github.com/org/backend` does not need two sessions in Claude Managed Agents (beta). Give the first repository the `mount_path` `/workspace/frontend` and the second `/workspace/backend`, and write a `url` and an `authorization_token` for each. In the PHP SDK these become two arrays with `'type' => 'github_repository'`, placed side by side in the `resources` argument of `$client->beta->sessions->create`.